EFS workspaces on Claude Platform, meaning those with the Enterprise Frontier Safeguards beta turned on, are off limits for protected health information (PHI). EFS isn't HIPAA-eligible, and it falls outside a customer's Business Associate Agreement (BAA). The boundary is also wider than one workspace. Putting PHI in a neighboring workspace of the same organization doesn't satisfy the rule, so those workloads belong in an organization that doesn't get EFS.